**What has Anthropic actually published about how much prompt caching cuts the cost of an agent loop on the Claude API?**

The published range is a several-fold cost reduction at high cache hit rates. Current figures are on Anthropic's Cost Optimization page, and per-model numbers change with each model release.

Loops gain so much because each turn resends the whole growing conversation, and caching reprices the already cached part at the model's cache-read rate.

Use the range as a sanity bound. After estimating your caching ceiling, the most that caching could save, hold it against the published range, and recheck your arithmetic if it falls well outside. The range is directional and depends on a high hit rate, so it guarantees nothing for your project until you measure.